**Q: What do you call it when several agents run at once on independent tasks, and what is it good for?**

A: Anthropic's "Building Effective AI Agents" guide calls this a parallel workflow. Independent tasks are distributed across multiple agents simultaneously, and the results are merged or processed concurrently. According to the guide, the pattern excels when tasks require diverse perspectives or specializations. Speed is the other benefit that the guide names: it says that concurrent processing in parallel workflows enables significant speed improvements.